# How to authenticate Claude Code's gateway model discovery request

Gateway model discovery lets Claude Code fill its `/model` picker from your gateway's `/v1/models` endpoint. These steps make sure the request is sent and carries the credential you intend.

1. **Confirm that your setup is eligible.** Only the Anthropic Messages format supports discovery. Point `ANTHROPIC_BASE_URL` at the gateway, because an unset value or `api.anthropic.com` disables the feature. Check that no `CLAUDE_CODE_USE_*` provider variable is set, since any one of them blocks discovery even with a base URL present.

2. **Enable the feature and provide a credential.**

   ```bash
   export ANTHROPIC_BASE_URL=https://gateway.example.com
   export ANTHROPIC_AUTH_TOKEN=your-gateway-token
   export CLAUDE_CODE_ENABLE_GATEWAY_MODEL_DISCOVERY=1
   ```

   On v2.1.248 or later, `ANTHROPIC_AUTH_TOKEN` goes out as a bearer token in `Authorization`, with the `apiKeyHelper` value as the fallback. A resolved API key such as `ANTHROPIC_API_KEY` goes out in `x-api-key`. A helper value with no other credential fills both headers. Company sign-in changes this: its token occupies `Authorization`, and `x-api-key` isn't sent.

3. **Add extra headers if the gateway needs them.** Anything in `ANTHROPIC_CUSTOM_HEADERS` accompanies the request. A non-empty custom header overrides the built-in header with that name, ignoring letter case. Under company sign-in, a custom `Authorization` or `x-api-key` is discarded.

4. **Don't rely on custom headers as the only credential.** Claude Code skips discovery when neither built-in credential header resolves, even if a custom header holds a key.

5. **Verify.** Run `claude --debug`. A `[gatewayDiscovery] skipped` line in the debug log indicates that no credential value resolved.